The Learning Commons connector is part of Claude for Teachers, Anthropic's free offering for verified K-12 educators in the US. According to Anthropic, the connector lets Claude draw on academic standards in all 50 states. Its reach goes below the level of the standard itself, down to the smaller learning competencies that sit under each one.